**Q: My understanding is that LetsFG narrows flight results down to just three options. Is that correct?**

That's correct. The LetsFG listing in the Claude marketplace puts it as "three picks instead of three hundred." After searching airlines, pricing the full trip and checking each flight's history, the plugin hands you one flight labelled best overall, one labelled most convenient and one labelled cheapest. Each of the three comes with the reason it was chosen, so you can see why LetsFG put a given flight in that category and decide which of the three priorities fits your trip.